**How much difference did Claude Code make to Kindora's development pace? I'd like numbers if there are any.**

The main figure comes from co-founder Justin Steele, who said: "We pushed 10 times more code than before, with fewer errors." Kindora, a grant prospecting platform for nonprofits, had been under construction since April 2025, with a hired developer helping to move the prototype toward a real product. Steele tried Claude Code in July 2025. According to Anthropic's case study, Kindora moved from working prototype to launched beta in weeks after adopting it, and the beta launched in August 2025. "It just changed everything," Steele said of Claude Code.